A game studio generates quest dialogue through the Claude API. It has already cached its prompts, trimmed its inputs and outputs, and batched what it can, yet the spend is still over target. The developer wants to know what is left and what it will cost in writing quality.

What remains are the tradeoff levers, which exchange cost for intelligence. There are four on the Claude API: budgets, effort, model choice and multi-model architectures. Unlike caching or batching, each one changes what the model can do, so pushing any of them too far can show up as worse dialogue.

The studio is at the right point to consider them, because tradeoffs come after the free wins that leave quality untouched. With an eval for dialogue quality in place, the developer changes one lever, tests it against the eval, and keeps or reverts it.